**Exploring and updating process data from Claude**

"Explore and update your Process Street data" is the one-line summary of an integration that can be added to Claude. The wording covers two activities: looking through the data and changing it. That tagline belongs to the Process Street entry in the Claude marketplace on claude.com, where a link labeled "Add to Claude" opens in a new tab.